**Linked accounts** is the area of Anthropic's Verification Portal where an admin or owner can unlink a Claude Platform user profile (the record a platform keeps for one end customer) from their Anthropic organization. It matters because a profile links to one organization at a time. While an existing link stands, an attempt to link the profile to another organization is refused with **This partner profile is already linked to a different organization**. Once an admin or owner of the currently linked organization has unlinked it there, the platform creates a new enrollment link and sends it to the end customer.